**`CLAUDE_CODE_USE_ANTHROPIC_GOOGLE_CLOUD` is set in my environment. Do the normal fixes for "Google Cloud credentials expired or invalid" still apply?**

No. With that variable set, follow the troubleshooting steps for Claude Models on Google Cloud (Anthropic managed) instead.

The Claude Code steps that it replaces are the ones for Google Cloud's Agent Platform credentials: running `gcloud auth application-default login`, refreshing an LLM gateway token, or checking the key file in `GOOGLE_APPLICATION_CREDENTIALS`. Checking for the variable early tells you which set of steps to use. Separately, a hint saying that credentials are managed by this environment means the app that launched Claude Code owns the credential, and then your choices are to retry or contact your administrator.